`start.sh` and `on-work.sh` are the two host scripts of the docker-memory demo in Anthropic's claude-quickstarts repository. `start.sh` execs the poller below, using the environment ID from `claude-lock.json` and the environment key from `.env`. `on-work.sh` runs once per claimed work item: it reads the item's per-session `secret` from stdin, runs an attached `--rm` container with only that secret, and refuses items that carry no secret. `SANDBOX_DOCKER_RUN_ARGS` adds `docker run` flags.

```sh
ant beta:worker poll --on-work on-work.sh
```